The `tools.agent_toolset_20260401.configs.web_search` block is part of `anthropic_beta_bedrock_agent`, the Anthropic Terraform provider's data source for a Managed Agents agent on Amazon Bedrock. It exposes five read-only attributes. `allowed_domains` and `blocked_domains` are lists of strings, and `enabled` is a boolean. `permission_policy` is the permission policy for tool execution, while `user_location` gives the approximate user location for search result localization.

```text
tools.agent_toolset_20260401.configs.web_search
  allowed_domains    (List of String)
  blocked_domains    (List of String)
  enabled            (Boolean)
  permission_policy  (Attributes)
  user_location      (Attributes)
```